**Q: When an MCP tool call fails, should my Rust client still run the result through the output schema check?**

It should not. An error result carries a message, not data, so the Rust client in the Model Context Protocol (MCP) client tutorial exempts it. Its `validate_tool_output` method, which checks a `CallToolResult` against the tool's declared `outputSchema`, opens with two early exits:

```rust
let Some(validator) = self.output_schemas.get(name) else {
    return Ok(());
};
if result.is_error.unwrap_or(false) {
    return Ok(());
}
```

The first exit covers tools with no compiled validator in `output_schemas`, the map from tool name to `jsonschema` validator. The second covers results with `is_error` set. An absent `is_error` counts as `false`, so such a result proceeds to validation.